A grant-writing assistant for small charities keeps delivering drafts with the last sections missing. Its Go client hangs up on two signals: any report of a problem, and any notice that the agent has stopped working.

Neither signal is necessarily the end of a Claude Managed Agents turn. After a `BetaManagedAgentsSessionErrorEvent`, work can stay open, so the loop logs the message and keeps streaming. A `BetaManagedAgentsSessionStatusIdleEvent` whose `StopReason.Type` is `"requires_action"` says that the session is waiting on the client, so leaving would abandon the pending step.

```go
events:
for stream.Next() {
    switch event := stream.Current().AsAny().(type) {
    case anthropic.BetaManagedAgentsSessionErrorEvent:
        fmt.Printf("\n[Error: %s]\n", event.Error.Message) // stay
    case anthropic.BetaManagedAgentsSessionStatusIdleEvent:
        if event.StopReason.Type != "requires_action" {
            break events
        }
    case anthropic.BetaManagedAgentsSessionStatusTerminatedEvent:
        break events
    }
}
```

With the Go SDK, the exits are an idle event with another stop reason and a terminated event. Paused tool calls still need an `OfUserToolConfirmation` reply from the client.